Kwame runs Claude Code from his own program, with no interactive terminal, to triage support tickets. When a long turn proves harder than expected, his program asks to switch models, and he remembers the switch arriving only after the turn had finished. He added code to cut turns short as a workaround.

The request he sends is the `set_model` control request. Claude Code 2.1.212, released on July 17, 2026, changed headless and SDK sessions to apply it mid-turn: the next model round-trip, meaning the next call to the model and its reply, uses the new model instead of waiting for the next turn. On 2.1.212 or later, Kwame can send `set_model` while a turn is running and drop the workaround. The change was made for headless/SDK sessions.